**Q: I saw something called comp-analysis in one of Anthropic's GitHub repos. What is it for?**

It is a skill in the HR plugin, which sits in the `human-resources` folder of Anthropic's repository anthropics/knowledge-work-plugins. The skill analyzes compensation in three ways: benchmarking, band placement and equity modeling. Its stated purpose is to help benchmark pay against market data for hiring, retention and equity planning. The HR plugin is a people operations plugin designed primarily for Cowork, Anthropic's agentic desktop application, and it also works in Claude Code. To install it:

```bash
claude plugin marketplace add anthropics/knowledge-work-plugins
claude plugin install human-resources@knowledge-work-plugins
```